**Is there a Sentry integration for Claude Code, and do people actually use it?**

Yes. The Claude plugin marketplace on claude.com lists a plugin named Sentry, described there as a "Sentry Plugin for Claude Code to help with debugging including MCP and skill capabilities." It links Claude Code to a Sentry environment for error monitoring and debugging, and one of the skills it ships is called sentry-code-review. As for usage, the marketplace listing showed 38,810 installs for the Sentry plugin. The listing also has a link for viewing the plugin's source.